Messaging between Claude Code sessions stays within a single machine on every provider except a Claude subscription. That restriction covers the Anthropic Console as well as all the cloud providers, yet none of them loses the capability entirely. Claude Code v2.1.224 is the minimum version on macOS and on Linux, with Linux inside WSL 2 counted as Linux. The feature is named cross-session messaging.